Suppose a request definition is saved in a YAML file or a JSON file, and its author would like to send it to the Claude API and filter the reply without leaving the terminal. File input in both formats, response filtering and output formatting are all features of one command-line tool, which presents every Claude API resource as its own subcommand. That tool is the `ant` CLI.